**`forceLoginOrgUUID`**

`forceLoginOrgUUID` limits which organizations users can sign in to in Claude Desktop. In a Claude Desktop on 3P deployment (the app running on a third-party cloud provider) managed through the Enterprise Admin Console, it is what enforces the organization's settings, since the console alone doesn't keep a device on them. Admins deploy the key in a machine-level managed profile. Its value should list the Enterprise Admin Console organization and every other organization users still need during the overlap period, when Claude Enterprise and the new deployment both run.